**Worked example: three Claude Science setting updates**

An administrator wants to know how the organization's Claude Science settings changed, and calls the Claude API endpoint `GET /v1/compliance/activities`. Setting changes arrive as `ClaudeOrganizationSettingsUpdated` activities. Every item in an activity's `updates` array has a `type` naming the setting, plus optional, nullable `previous_value` and `current_value` fields for the moments just before and just after the change. Suppose the administrator collects these three items (the connector id is a placeholder):

```json
[
  {"type": "claude_science_featured_connectors_default_changed",
   "previous_value": null, "current_value": false},
  {"type": "claude_science_featured_connectors_enabled_list_changed",
   "previous_value": [], "current_value": ["connector-a"]},
  {"type": "claude_science_local_work_import_enabled",
   "previous_value": false, "current_value": true}
]
```

The first item concerns the organization-wide default for featured connectors in the standalone Claude Science desktop app. Before the change no default was set, so the plan default applied. Afterward, featured connectors that are not set individually are off for members. A null in `current_value` would instead have meant that the change removed the default and the plan default applies.

The second item concerns the list of featured connectors individually turned on for members in that app. It went from none to one id. An empty list and null both mean none. The matching type for connectors individually turned off is `claude_science_featured_connectors_disabled_list_changed`, which also carries arrays of id strings.

The third item is an optional boolean or null. It shows that the organization turned on the Claude Science setting that lets members reach projects, sessions, and artifacts saved earlier on their computer under other sign-ins, and add them to their account in the organization.